**The `external_user_details` object**

`external_user_details` is a nested object in the example response of Get User Profile, the beta Claude API endpoint that fetches a user profile by ID. It has seven fields in that example: `account_status`, `country`, `email_hash`, `entity_type`, `name_hash`, `onboarded_at` and `reference_id`. The two hash fields are null, and `onboarded_at` is a timestamp.

```json
"external_user_details": {
  "account_status": "active",
  "country": "US",
  "email_hash": null,
  "entity_type": "business",
  "name_hash": null,
  "onboarded_at": "2024-11-02T08:15:00Z",
  "reference_id": "user_12345"
}
```